Claude Fable 5.1 accepts a conversation that returns to it from Claude Fable 5.2, and the request succeeds with no error. It can't read the thinking blocks (reasoning) that Claude Fable 5.2 added, so the Claude API drops them and leaves them off the bill. Your code should go on sending the whole conversation when it switches models and when it switches back. The API handles removal of the unreadable blocks itself.